**We're on Team. The admin Model picker for Claude Tag shows only our allowed models, but people see more choices in their DMs with Claude. Why the mismatch?**

On the Team plan, and in some Enterprise organizations, Claude Tag doesn't apply the `availableModels` allowlist from Claude Code server-managed settings. In that case Claude offers your organization's full Claude Tag model list in two places: when someone asks it to switch models, and in the model selector for direct messages. It also starts sessions on a scope's **Model** setting without comparing that model to the allowlist.

The **Model** picker in admin settings is the exception. It continues to list allowed models only, which explains the shorter list you see there.